**Q: Does Claude notice things buried in a text thread, like someone's food restrictions, or must I spell all of that out?**

When Claude reads a Messages thread, which it does through the "Read and Send iMessages" extension of Claude for Desktop on a Mac, it analyzes the conversation for key details. Those details then steer both its web research and the note it saves.

Take a potluck thread that mentions a couple of vegetarians, one gluten-free guest and a casual backyard gathering on Saturday afternoon. In one worked example, Claude picked up all three points, suggested salted caramel swirl brownies, and added a gluten-free mini-recipe using almond flour to the Apple Note. Your own constraints, such as baking on Friday night, belong in your request.